A fitness app's refactoring agent plateaus on tricky changes, and its developer has budgeted two weeks to let it call a stronger Claude model for help on hard decisions. That design is the advisor pattern, in which a cheaper executor model runs the loop and consults a frontier model.

Two simpler measurements should come first. Sweep effort on the executor to see what higher settings buy, then price the stronger model running alone, both in cost per completed task.

On Anthropic's coding benchmark, the flagship advisor pairing landed about on the executor model's own effort curve, so the advisor bought roughly what more effort did. An advisor is an architecture change, and it pays only when the capability gap is wide and the executor actually consults. It is worth keeping only if it beats both single-model baselines on the app's own tasks.